# Side by side: one diagnostic function, sync and async, on `anthropic` Python SDK 1.x

The two functions below do the same job. Each sends a request through `.with_raw_response`, the accessor that returns the HTTP response object, and prints details from it.

```python
def inspect(client):
    raw = client.messages.with_raw_response.create(...)
    print(raw.status_code, raw.headers["request-id"], raw.elapsed)
    print(raw.text())
    body = raw.read()
    return raw.parse()
```

```python
async def inspect(client):  # client is an AsyncAnthropic
    raw = await client.messages.with_raw_response.create(...)
    print(raw.status_code, raw.headers["request-id"], raw.elapsed)
    print(await raw.text())
    body = await raw.read()
    return await raw.parse()
```

**The line they share.** The first `print` is identical in both. Status, headers and elapsed time are plain attributes, and so are `.url`, `.request_id`, `.retries_taken` and `.http_response`. An async caller reads them with no `await`.

**What the sync version changed from 0.x.** It used to say `raw.text` and `raw.content`. On `APIResponse` these are method calls, and the second has a different name, `read()`. The `raw.parse()` line survived the upgrade unmodified.

**What the async version changed from 0.x.** It needed the same two renames plus `await` on all three body lines, `parse()` included. On `AsyncAPIResponse`, `parse()`, `json()`, `text()` and `read()` are coroutines.

**What either version may now add.** The 1.x classes offer `raw.json()` directly, written `await raw.json()` in the async function. They also offer `iter_bytes()`, `iter_text()` and `iter_lines()`; async code consumes them in the form `async for chunk in raw.iter_bytes():`. Adopting these is optional, because 0.x spellings such as `raw.http_response.json()` and `raw.http_response.iter_bytes()` continue to function.